# Reading a request log: when the budget runs out at an awkward moment

An agent on the Claude Messages API pairs a `claude-haiku-5-5` executor with a `claude-opus-5-6` advisor through the beta advisor tool (`advisor_20260301`). The team allows three advisor calls per conversation. The tool offers no conversation-wide limit, so the application keeps the count itself. A client tool named `run_tests` is also defined.

| Request | Advisor in `tools` | Response contents | `stop_reason` |
| --- | --- | --- | --- |
| 7 | yes | advisor `server_tool_use` (third call), `tool_use` for `run_tests` | `tool_use` |
| 8 | yes | `advisor_tool_result`, text | `end_turn` |
| 9 | no | text | `end_turn` |

**Request 7.** The count reaches three, but the advisor's `server_tool_use` block has no matching `advisor_tool_result`. That gap defines a pending call. It occurs here because the executor called a client tool in the same turn, and it can equally occur with `pause_turn`.

**Request 8.** Removing the tool now would break the rule that no call be pending at removal. The application sends the `tool_result` for `run_tests` as usual and leaves the advisor defined. The pending call executes at the start of this request.

**Request 9.** With nothing pending, the advisor is dropped. The API keeps the old `advisor_tool_result` blocks, and the model cannot call the advisor in this request. The `advisor-tool-2026-03-01` header remains, since the API needs it to accept those blocks.

This conversation contains no thinking blocks. If it did, request 9 could get a 400 error unless `thinking.block_binding.prefix_mismatch_behavior` were set to `"drop_block"` (beta header `thinking-binding-controls-2026-08-01`).